Small helical protein designs commonly contain no tryptophan and no tyrosine at all. A lab cannot measure the amount of such a protein by A280, its absorbance at 280 nm. To warn the lab about this, Claude tallies W and Y in each designed sequence and raises a flag whenever both totals come to zero. The step is one of the developability checks in the Binder Gauntlet skill, found in Anthropic's anthropics/life-sciences GitHub repository.